**I'm only on the C# side of things, and a teammate wrote the C++/CLI wrapper. I figure a `using` block is enough to clean it up?**

Yes, and it is the option that the Zoom plugin's UI Integration Guide for Zoom Video SDK Windows prefers. A `using` statement calls `Dispose()` automatically at the end of the block. The guide also shows an explicit form, in which you call `Dispose()` in a `finally` block. That call runs the wrapper's C++/CLI destructor, `~ManagedWrapper()` in the guide's sample class.

```csharp
// Option 1: Explicit dispose
var wrapper = new ManagedWrapper();
try {
    wrapper.Initialize();
} finally {
    wrapper.Dispose();  // Calls ~ManagedWrapper()
}
```

```csharp
// Option 2: using statement (preferred)
using (var wrapper = new ManagedWrapper()) {
    wrapper.Initialize();
}  // Dispose() called automatically
```